For a veterinary clinic's appointment software, a contractor is writing a unit test that checks what her Claude Fable 5.1 coding agent adds to the history in each round. She needs the exact order.

With turn-scoped system messages (a Claude API beta, header `mid-conversation-system-clear-at-2026-08-21`), a round that uses tools appends three messages:

```python
messages.append({"role": "assistant", "content": response.content})
messages.append({"role": "user", "content": tool_results})
messages.append(
    {"role": "system", "content": BATCH_NUDGE, "clear_at": "next_user_message"}
)
```

The first is the assistant turn, unmodified. The second is a user turn that carries tool results and nothing else. The third is the reminder `BATCH_NUDGE`: "First privately list what you need next; then request every item that doesn't depend on another's result in this one response." The API clears that system message once a later user message exists.